**`condition: service_started, restart: true` in the MCP tunnel stack**

The entry `mcp-proxy: {condition: service_started, restart: true}` sits under `depends_on` of `tunnel-client` in the reference Compose file for a Claude Enterprise MCP tunnel. With it, Compose stops the client ahead of the proxy and restarts the client along with the proxy.

```yaml
    depends_on:
      mcp-proxy: {condition: service_started, restart: true}
    restart: unless-stopped
    stop_grace_period: 70s
```

The client's 70s is longer than `drain_timeout` in its config. For `mcp-proxy`, which also uses `restart: unless-stopped`, the grace period is 35s, longer than `shutdown_timeout` in the proxy config.